A mistake to avoid when downloading from the Claude Files API in TypeScript is treating the first awaited value as the file itself. That value is a response object, and the content has to be read out of it before it can be wrapped in a `Buffer`:

```typescript
const response = await client.files.download("file_011CNha8iCJcU1wXNR6q4V8w");
const content = Buffer.from(await response.arrayBuffer());
```

The response comes from `client.files.download`, and the content from `response.arrayBuffer()`. Use Anthropic's SDK 0.119.0 or later with no beta header, and keep in mind that Amazon Bedrock and Google Vertex AI lack this API.